**Letting the Linear agent act, not only reply**

An agent that should take actions in Linear or GitHub, instead of only posting a reply, needs tool configuration and a credential. In the Linear × Claude Managed Agents quickstart, the credential goes in `vaults/<name>.yaml`, a file type that the `ant apply` command has managed since ant 1.34, and the session is given `vault_ids`. The agent file `agents/linear-assistant.md` gains `mcp_servers` and `mcp_toolset`, pointing for example at Linear or GitHub MCP. The quickstart's CLAUDE.md calls this option the MCP tools extension.